**For a dashboard, I count `role: "user"` messages in Claude remote session transcripts and label the total "human prompts". A colleague says that label is wrong. Who's right?**

Your colleague is. In a remote session transcript from the Compliance API (available to Claude Enterprise organizations), a `user` message is not always written by a person, so that count can overstate human input. It also doesn't measure everything Claude received, because the transcript does not include every message that reached Claude.

What you do get is user prompts, assistant responses, tool calls and tool results, carried in `text`, `tool_use` and `tool_result` content blocks. Thinking blocks and images are never included. A label such as "user-role messages in the transcript" would be accurate.